**`dev.azure.com` and `your-org.visualstudio.com` in Claude Desktop's allowed hosts**

`dev.azure.com` and `your-org.visualstudio.com` are examples of the host that appears in an Azure DevOps repository's `https://` URL. Because Git over SSH to Azure DevOps will stop working in Claude Desktop chats and tasks, clones move to that URL. If the deployment's list of allowed hosts allows the Azure DevOps SSH host, the administrator should also allow the HTTPS host. This applies to Claude for Government and Claude Desktop on third-party (3P).